**We use Claude Platform on AWS. Can I reuse my Bearer-key curl command to fetch file metadata?**

The AWS request looks different. On Claude Platform on AWS, the Get File Metadata call (from the beta files API reference) goes to a regional host and is signed with AWS SigV4 using your AWS credentials:

```bash
curl https://aws-external-anthropic.$AWS_REGION.api.aws/v1/files/$FILE_ID \
    -H 'anthropic-version: 2026-10-21' \
    --aws-sigv4 "aws:amz:$AWS_REGION:aws-external-anthropic" \
    --user "$AWS_ACCESS_KEY_ID:$AWS_SECRET_ACCESS_KEY" \
    -H "x-amz-security-token: $AWS_SESSION_TOKEN" \
    -H "anthropic-workspace-id: $ANTHROPIC_AWS_WORKSPACE_ID"
```

Your region appears twice, in the hostname and in the `--aws-sigv4` string. The access key ID and secret key go in `--user`, the session token in `x-amz-security-token`, and your workspace ID in `anthropic-workspace-id`. The path is still `/v1/files/` followed by the file's ID.